**Q: What enterprise requirements did Harvey have to satisfy when it rolled out Claude?**

Anthropic's case study on Harvey, the legal AI company, describes the requirements as stringent and names three. The deployment had to meet security and privacy standards. It had to follow strict compliance protocols. It also required rolling out significant capacity across multiple regions, in accordance with local data processing requirements. Harvey met these while integrating Claude into its platform in under a month, and the case study lists deployment at enterprise scale with enterprise-grade security and privacy among its key results. It does not name the specific standards, protocols or regions involved.